Most AI-generated code is not properly reviewed, tested or checked against company standards before deployment, according to an Anthropic customer story. Closing that gap takes automatic review, testing and validation against production requirements, and the checks have to cover all code, whether a person or an AI tool wrote it. The company that Anthropic profiles for doing this is Qodo, which builds on Claude both to generate code and to verify that it is fit for production.